**Which `tool_use_id` does a mid-job update use, and how often should I send one?**

Use the ID of the original call. On the Claude API, a progress update for an async tool call is a late result, which is a `tool_result` sent after the call's first one, with `status` set to `running`:

```json
{
  "type": "tool_result",
  "tool_use_id": "toolu_01",
  "content": "Job 12: 120 of 228 tests done so far. FAILED test_login",
  "status": "running"
}
```

Claude gets the partial output while the tests keep going. As for frequency, bear in mind that each update costs a request and a response from Claude. Gather whatever arrives between requests and send it as one block, not as a stream of small updates.